# Troubleshooting: Claude answered in text when a visual was expected

**Symptom:** A question about the weather, a recipe or a game in the Claude apps gets a plain text reply rather than a visual display.

Work through these checks in order.

**1. Which device is in use?** The visual weather display, which shows current conditions and forecasts for a location, appears on web and desktop only. Recipe cards have the same restriction. On Claude for iOS and Android, both arrive as text in the conversation with the same information. A text forecast on a phone is the expected result.

**2. Is web search turned on?** Visual responses are open to all Claude users, but the weather and recipe widgets, known as data display widgets, require web search to be enabled.

**3. Is the connection working?** Data display content depends on an active internet connection and may be affected by connectivity issues.

**4. Was the question about sports?** Claude can report live scores, recent results, upcoming games, standings and detailed game stats, but sports data is shown as text on every platform. There is no sports widget on web, desktop or mobile. Detailed game stats are also unavailable for golf and NASCAR.

**5. Would different wording help?** Nothing special has to be done to trigger a visual, because Claude judges from the question whether one is appropriate. When it chooses text and a visual was wanted, rephrase the request to ask for the thing directly. "Show me a recipe for chocolate chip cookies" is a better prompt for a recipe card than "Do you know any chocolate chip cookie recipes?"